No user in an organization can download the product or sign in to it until an admin has switched it on: that is the one extra setup step for Claude Science. Everything else about accounts is familiar to a team that already uses Claude, since the single sign-on (SSO) and SCIM provisioning work matches that of any other Claude surface, according to Anthropic's Claude Science adoption roadmap.